An approval given with "Yes, and don't ask again" in a subdirectory of a git repository covers the entire repository in Claude Code. That happens because the rule is kept at the repository root, or at the main checkout's root for a worktree. The root location isn't used on Windows, outside git, when your home directory is the repository root, or when the root, its `.git` entry or its `.claude` entry isn't owned by your user; the file then sits with `.claude/settings.json`. The file in question is `.claude/settings.local.json`.